Whenever the shipping carrier's lookup times out, Ingrid's Python customer-service bot throws an exception and the whole conversation dies. Her first fix was to skip the failed call silently.

With Claude API tool use, a failed tool still needs a tool result block, because every tool request from Claude must be answered. She wraps the call in `try`/`except` and reports the failure:

```python
try:
    tool_output = run_tool(tool_request.name, tool_request.input)
    tool_result_block = {
        "type": "tool_result",
        "tool_use_id": tool_request.id,
        "content": json.dumps(tool_output),
        "is_error": False
    }
except Exception as e:
    tool_result_block = {
        "type": "tool_result",
        "tool_use_id": tool_request.id,
        "content": f"Error: {e}",
        "is_error": True
    }
```

`run_tool` is her own function that executes the named tool, and `tool_request` is Claude's tool use block. On failure, `content` carries the error message, `is_error` is `True`, and `tool_use_id` still matches the request.